Priya is a backend developer on the Claude Max plan. She codes with Claude Code during the day, drafts documents in Claude Desktop, and asks questions on her Android phone on the train. She has started a spreadsheet to work out how much to prepay for each app separately.

The spreadsheet is unnecessary. A Claude usage bundle, which is a discounted pre-purchase of usage credits, gives her one balance. That single pool applies across Claude, Claude Desktop, Claude Mobile on iOS and Android, Claude Code, Claude Cowork, and third-party products that use her Claude account.

Priya only has to estimate her total use beyond the plan's included limits, because that is when bundle credits apply. With usage credits enabled, she buys a bundle under Settings > Usage, and the same balance serves every one of those products.